A theater box-office company runs separate Anthropic organizations for rehearsal and for live sales. Someone copied a health-check config from one to the other, including the saved ID of an alert receiver. Listing receivers works, yet fetching that particular one returns `404`.

The receiver is an organization webhook endpoint, a URL registered through the Admin API (beta on the Claude API, header `anthropic-beta: webhooks-2026-10-07`). A request such as `GET /v1/organizations/webhooks/{webhook_endpoint_id}` returns `404` when the ID matches no endpoint in your organization. Since the list call succeeds with the same header and credential, the ID is the thing to check. This Python SDK code prints the valid ones:

```python
client = anthropic.Anthropic()

for endpoint in client.beta.organization.webhooks.list():
    print(f"{endpoint.id}: {endpoint.url} ({endpoint.state})")
```

The config should hold the `id` printed beside the intended URL.